**Working out what an incoming notification is about**

Ibrahim's PHP endpoint receives event notifications from Anthropic and looks up the matching row in his database. Each payload's generic identifier doesn't say what kind of thing it points to, so he keeps a side table that maps event kinds to database tables.

Named resource IDs in webhook event data fit this job. Version 1.21.0 of the Anthropic PHP SDK (2026-12-14) added fields such as `session_id` to webhook event data, so the field name states which resource the ID belongs to. That release also deprecated `data.id`, the generic field that Ibrahim has been reading.

He upgrades to 1.21.0 or later and rewrites his handler to use the named field. For an event about a session, it reads `session_id` from the event data in place of `data.id`.